Before building a Team Chat app, a person needs two things, according to the Zoom plugin's Team Chat setup guide in Anthropic's knowledge-work-plugins repository: a Zoom account and sufficient permissions on it. Being the account owner or an admin satisfies the second condition. Anyone else requests help from an admin, and under User Management, then Roles, Role Settings and Advanced features, the View and Edit boxes get checked for the role called Zoom for developers.